**Claude Team and Claude Pro compared, as of the May 1, 2024 launch**

Anthropic defined much of the Claude Team plan in relation to the Claude Pro plan. The table sets out what the launch announcement said on four points.

| Point | What Anthropic said about the Team plan |
|---|---|
| Pro features | All of them are included |
| Usage | Greater per user than on Pro |
| Administration | Tools for user and billing management were introduced |
| Models | The full Claude 3 family, including Opus, Sonnet and Haiku |

**What carries over from Pro.** Every Claude Pro feature is part of the Team plan. The ones Anthropic named were priority access during high-traffic periods, early access to new features and greater usage rates.

**Where Team exceeds Pro.** Each user on the Team plan gets more usage than a Pro user does. In Anthropic's words, this lets "every teammate" significantly increase the number of chats they can have with Claude.

**What Team introduced for administrators.** The plan brought administrative tools for controlling users and billing. Anthropic said these make onboarding easier and mean less overhead.

**Model choice.** At launch, a Team workspace had access to the whole Claude 3 model family, including Opus, Sonnet and Haiku. Anthropic presented these as models tailored for different use cases and invited teams to choose the one best suited to their specific business needs.